Out of habit, Tomasz taps a key whenever his terminal looks busy, and twice now Claude has stopped following up on his pull request right afterward. The cause is how Claude Code handles interruptions during a watch, the ongoing work on a pull request that begins after `/ship`'s review or when you type `/steward`.

In a terminal, pressing `Esc` or `Ctrl+C` can end the watch, whether he presses it at the Claude Code prompt or while Claude is working. A single press can be enough, and Claude Code doesn't ask for confirmation. His teammate, who uses the Code tab of the Desktop app, has a similar risk: stopping Claude there can end the watch too. If Tomasz ends one by accident, he types `/steward` to start watching again.